"Never classify silently" is the first guardrail of the `/ai-inventory` skill in Anthropic's claude-for-legal ai-governance-legal plugin. Classifying here means assigning an AI system its role and risk tier under the EU AI Act. The skill tells Claude that the classification walk-through must be visible to the user and that Claude must not auto-classify a system from its description. The walk-through runs on an existing record through the `classify <id>` argument and updates `role`, `tier`, `role_basis` and `tier_basis`.